**I'm new to MCP tunnels in Claude Enterprise. Is there a log message that tells me Anthropic let my tunnel in?**

Yes: look for `relay authenticated` in the log of the tunnel client, the `tunnel-client` container. That message shows that Anthropic accepted your connect token. On a healthy install you should see two things. The `relay authenticated` lines list your route names, and the log has no `at capacity` line. Searching for both phrases at once with `grep -E "relay authenticated|at capacity"` covers the check. If yours is a research preview tunnel in claude.ai, this applies only on release 3.0.0 or later.